A Claude Code session running in a Slack channel can be blocked by that one channel's budget even though the organization may have budget left elsewhere. To lift the block, ask an org owner or the manager of the channel to increase the limit in the channel's Claude settings on claude.ai. The error for this case starts with `You've hit your channel's monthly spend limit`.